Some time ago, a freelance web consultant linked Claude Code to his clients' task boards. His configuration points at `https://mcp.asana.com/sse`, and he wonders whether that address will keep working.

According to the README of the Asana plugin in the `anthropics/claude-plugins-official` repository, that address belongs to Asana's V1 beta MCP server, which is deprecated. The README gives its shutdown date as Wednesday 5 August 2026. The Asana plugin instead uses the V2 server:

```
https://mcp.asana.com/v2/mcp
```

Moving over takes more than changing the URL. The V2 server requires each user to bring their own Asana OAuth app, because it does not support Dynamic Client Registration. The consultant can migrate by running `/asana-setup` inside Claude Code, or by creating the OAuth app and adding the V2 server by hand.